**Q: Which events end a turn and which just get printed? Looking for a cheat sheet for a Python handler on Claude Managed Agents with async tools.**

Two events end it: `session.status_terminated`, and a `session.status_idle` whose `stop_reason.type` is anything but `requires_action`. Anthropic's example handler returns True for those:

```python
if event.type == "agent.message":
    for block in event.content:
        if block.type == "text":
            print(block.text)
elif event.type == "session.error":
    print(f"Session error: {event.error.message}")
elif event.type == "session.status_idle":
    if event.stop_details:
        print(f"Stopped early: {event.stop_details.type}")
    return event.stop_reason.type != "requires_action"
return event.type == "session.status_terminated"
```

Agent messages have their `text` blocks printed. A `session.error` is reported and reading continues, since the scripts that the agent uses to call tools can stay open. An idle carrying `stop_details` signals an early stop, such as a refusal, and its `type` is shown.